An integration engineer is wiring an MCP client to Zoom's whiteboard service and has to type a server address into the configuration. He wants to know which URL to enter and what to try if the first choice does not work in his client.

Zoom's Whiteboard MCP server exposes two endpoints, one for each transport, as listed in the `zoom-mcp/whiteboard` skill of the Zoom plugin in anthropics/knowledge-work-plugins. Streamable HTTP is the recommended transport, and SSE is the fallback:

```text
Streamable HTTP (recommended): https://mcp-us.zoom.us/mcp/whiteboard/streamable
SSE (fallback):                https://mcp-us.zoom.us/mcp/whiteboard/sse
```

He starts with the `/mcp/whiteboard/streamable` address and keeps the `/mcp/whiteboard/sse` address as his second option. Both sit on the same host, `mcp-us.zoom.us`, and differ only in the last path segment.